# Anatomy of a hook matcher in the Claude Agent SDK

In the Claude Agent SDK, a hook is a callback function that runs your code when an agent event occurs. A matcher is the entry that pairs callbacks with a filter, so that they fire only for some occurrences of the event. It has four options.

**`hooks`** (`HookCallback[]`) is the only required option. It lists the callbacks to execute when the pattern matches.

**`matcher`** is a string pattern with a default of `undefined`. The value it is tested against changes with the event type. Tool-based hooks such as `PreToolUse` compare it with the tool name, and `Notification` hooks compare it with the notification type. The rules are the same ones that govern matchers in Claude Code settings files. An MCP tool is addressed as `mcp__<server>__<action>`, where the server part is the key you gave the server in `mcpServers`, spelled according to the MCP tool naming convention. Leaving `matcher` out runs the callbacks on every occurrence of the event, so target specific tools whenever possible.

**`timeout`** is a number of seconds. Without it, Claude Code applies the event's default timeout, and SDK callbacks follow the defaults for `command` hooks.

**`onFailure`** (`on_failure` in Python) decides what a failed callback does. It accepts `"continue"` or `"block"` and defaults to `undefined`. The value `"block"` stops the action when a callback fails. It requires TypeScript Agent SDK v0.3.317 or later, or Python Agent SDK v0.2.177 or later, and `Stop`, `SubagentStop`, `TaskCompleted` and `TeammateIdle` ignore it.

```typescript
import type { Options } from "@anthropic-ai/claude-agent-sdk";

const options: Options = {
  hooks: {
    PreToolUse: [
      { matcher: "Bash", hooks: [checkPolicy], timeout: 10, onFailure: "block" }
    ]
  }
};
```

Here `checkPolicy` is a callback you write, and it gets ten seconds to finish.